**Our Claude for Government host has two DNS names that go to the same place. It shouldn't matter which one I download the Office manifest from, should it?**

It does matter. The identity of the Claude for Microsoft 365 add-in (early access in Claude for Government) follows the host name in the address you download the manifest from, `https://<claude-for-government-host>/office/manifest-fedstart.xml`. The manifest is the XML file that tells Office where to load the add-in from, and files downloaded under two different names install as two separate add-ins. When your host answers to more than one name, pick one of them and use it for every download, including any later re-download of the file.